An art director is reviewing a written aesthetic brief that Claude drafted ahead of a festival poster. It says plenty about color, and she wants a checklist to see whether anything else should have been covered.

The canvas-design skill in Anthropic's anthropics/skills repository supplies one. It calls the brief a design philosophy, and it tells Claude to capture the visual essence by expressing how the philosophy manifests through five aspects:

- Space and form
- Color and material
- Scale and rhythm
- Composition and balance
- Visual hierarchy

Color is only half of one item, paired with material. To check the draft against the skill, she can look for the treatment of space and form, then scale and rhythm, then composition and balance, and finally visual hierarchy. All five belong within the philosophy's 4-6 paragraphs.